A freelancer is asked by a two-chair barbershop to cut the cost of its appointment-reminder writer, which uses the Claude API and bills a few dollars a month. He feels obliged to come back with at least one change to justify the review.

He sizes each applicable lever, including prompt caching, batch processing, input hygiene, and effort or model choice, by its savings ceiling, the most it could save. A lever belongs on the shortlist only if that ceiling would repay the paid validation runs and the effort involved. On a bill this small, none does, and the honest shortlist is empty. "Nothing here is worth changing" counts as a successful finding in a Claude API cost review, not a failure. The freelancer reports it plainly, together with the cost profile that shows where the tokens go.